# Handoff checklist: from a claude.ai prototype to a Claude API integration

A product manager tested a secondhand-furniture listing assistant by dragging photos into claude.ai. Before engineers rebuild it on the API, these image limits need rechecking, because several differ by surface.

| Surface | Images allowed | Size per image |
| --- | --- | --- |
| claude.ai | 20 per message | 10 MB |
| Claude API | 600 per request, or 100 on models with a 200k-token context window | 10 MB, base64-encoded |

- [ ] **Platform file size.** Claude Models on Google Cloud (Google managed) matches the Claude API at 10 MB base64-encoded. Amazon Bedrock permits half of that, 5 MB base64-encoded.
- [ ] **Pixel dimensions.** No image may exceed 8000x8000 px. An API request holding more than 20 images is subject to a stricter per-image cap.
- [ ] **Total payload.** The image count is not the only ceiling. The first-party Claude API limits a request to 128 MB, other platforms set their own figure, and that limit can arrive before the count does.
- [ ] **Upload path.** The Files API stores an image once and returns a `file_id`, and referencing that ID keeps payloads small. Requests with many large images can still fail short of 600, so shrink dimensions or file sizes before uploading. Amazon Bedrock and Claude Models on Google Cloud (Google managed) accept only base64 sources.
- [ ] **File types.** Accept JPEG, PNG, GIF and WebP (`image/jpeg`, `image/png`, `image/gif`, `image/webp`), and convert anything else before sending.
- [ ] **Animated uploads.** Animation is unsupported. If a seller uploads a rotating GIF of a chair, only the first frame is used.